**Four wrong assumptions about calling the Claude Enterprise Analytics API**

The Claude Enterprise Analytics API reports engagement, adoption and cost data for Claude Enterprise organizations. Each assumption below leads to failed requests or wrong figures.

*"A second key doubles my throughput."* The rate limit is counted for the organization, not for each key. By default it is 60 requests per minute across all endpoints of this API, so extra keys draw on the same allowance. An organization that needs more contacts its Anthropic account team to discuss adjusting the limit.

*"I can send a list as one parameter value."* List parameters use bracket notation, with the parameter written once for every value. A filter for two products looks like this:

```
products[]=chat&products[]=claude_code
```

The `anthropic-version` header also belongs on every request, not just the first one.

*"A cursor is just a position, so I can re-sort and carry on."* A pagination cursor is the marker passed to fetch the next page of results, and it is bound to the query that issued it. On the cost and usage endpoints, an old cursor sent after a change to `products[]`, `group_by[]`, `order_by`, the date range or any filter gets a 400 error. New parameters require going back to the first page and sending no cursor.

*"`"41280.000000"` means about forty-one thousand dollars."* Amount fields are decimal strings in cents, so that value is $412.80 USD. Parse the string as a decimal, then divide by 100. Binary floating-point parsing is the wrong tool for values that might exceed several million dollars.